Checking Jira Cloud permissions in bulk, for example `EDIT_ISSUES` on issue 10001, uses a `projectPermissions` array sent to `POST /rest/api/3/permissions/check`. A caller asking about its own rights must supply a comma-separated `permissions` value, and can add `projectKey` or `issueKey`, on `GET /rest/api/3/mypermissions`. Seeing who belongs to a group takes either `groupname` or `groupId` on `GET /rest/api/3/group/member`. The jira-api skill in Anthropic's claude-tag-plugins repository documents all three endpoints.

```json
{"projectPermissions":[{"permissions":["EDIT_ISSUES"],"issues":[10001]}]}
```